**`ant__` and custom tool names**

`ant__` can't be used to begin a custom tool's name in Claude Managed Agents (beta), because the prefix is reserved. An agent that already has such a tool gets a 400 error on updates until one sends `tools` without that name. Session creation is also refused with a 400 error when the session's agent has such a tool, or when an agent in the `predefined_agents` list of `subagents` or `workflows` does. Rename or remove the tool in the same update that enables dynamic workflows.